`tunnel-ca` is the Kubernetes Secret that gives your certificate authority (CA) to the setup component of a Claude Enterprise MCP tunnel under the "Your own CA" option. First add the CA to the tunnel with an Owner. Next, replace the `certificates` block in the Helm `values.yaml`, and create the Secret from the directory that holds `ca.crt` and `ca.key`.

```yaml
certificates:
  caSecret: tunnel-ca
```

```bash
kubectl -n mcp-tunnel create secret generic tunnel-ca \
  --from-file=ca.crt --from-file=ca.key
```